# Worked Example: An In-House Lawyer at a Fintech Sets Up `regulatory-legal`

Consider an in-house attorney running `/regulatory-legal:cold-start-interview`, the setup skill of the Regulatory Counsel plugin in Anthropic's claude-for-legal repository.

**Practice setting.** She selects in-house. The skill therefore asks about her escalation matrix, who the GC/CLO (general counsel or chief legal officer) is, and when something goes to the business. Had she been at a midsize or large firm, the questions would instead have covered her approval chain, billing thresholds and who signs off above her.

**Sign-off.** Next comes a plain-English question: when a review turns up something needing a more senior person, who receives it? The skill's examples are a policy gap that needs a company decision, a comment letter taking a position for the company, a material regulatory change that rewrites practice, and a decision beyond her authority. She could give a name, a role such as the CCO or her boss, or "I decide myself." She answers "the GC," which tells the plugin whom to name when it says "loop in [X]" rather than "you can handle this."

**Company context.** Asked what the company does, she pastes a link to its latest 10-K; the company website, "about" page, Wikipedia article or a sentence on what it sells, to whom and how would also have served. The skill ranks this as the most important context, since SaaS, hardware distribution and services playbooks differ completely and the answer narrows which regulators are plausible.

**Regulators.** She names the CFPB ("We're a fintech, CFPB is obvious") and a state attorney general. The CFPB has structured feed support, as do the SEC, the FTC and US federal agencies via the Federal Register API. The state regulator has no automatic feed, so she must provide an RSS URL or enter items manually, as she would for an EU data protection authority. Other non-US regulators likewise need manual entry or user-provided feeds.